An engineer on a sports-statistics site has just registered the site's own cloud encryption key with Claude Platform. Attaching it to a workspace is permanent, so she wants a pass-or-fail check first.

The Admin API has a validation call for customer-managed encryption keys (CMEK). It takes the external key ID, the `ekey_` value returned when the key was registered, and needs an `org:admin` access token. In the Python SDK:

```python
client = anthropic.Anthropic()

validation = client.organization.external_keys.validate("ekey_<id>")

print(f"status: {validation.status}")
print(f"error: {validation.error}")
```

A passing check returns this:

```json
{ "type": "external_key_validation", "status": "success", "error": null }
```

When `status` is `failure`, the reason appears in the `error` field. Her script can print that reason and stop before the attach step.